How much migration work does a speed trial of another Claude model need? Enough that the model runs as it would ship, since only then do the timings represent what users would get. It does not need the complete move, which waits until a model has been adopted. The middle ground on the Claude API is to apply the candidate's breaking changes in a test runner, or behind a flag, and time the candidate after that.